**Worked example: letting a sales channel ask Claude Tag about code**

Consider a company whose sales staff work in a Slack channel and want to understand how the code in one of the company's GitHub repositories works. Their admin wants them to get answers from Claude but does not want Claude altering the repository. Claude Tag, which is used in Slack, has had an option for this case since Anthropic announced read-only GitHub access in its changelog on December 7, 2026.

The admin works through three questions.

**Is the plan eligible?** The feature is available on two plans, Team and Enterprise. In this example the company is on Team, so it qualifies.

**Who makes the change?** Setup belongs to admins, so the admin in this example does it on the sales team's behalf.

**Where is the setting?** The admin goes to Organization settings > Claude Tag > Claude's access and selects Read-only for the repository in question.

Once that is done, a salesperson can ask Claude in the channel how a part of the code works and get an explanation. This matches the purpose stated in the December 7, 2026 announcement, which was to let people in Slack ask Claude about a repository without letting Claude change it. Claude can't push changes or open pull requests on that repository unless another grant allows it.